The Claude API, Amazon Bedrock, Claude Platform on AWS, Claude Models on Google Cloud (Anthropic managed and Google managed) and Microsoft Foundry all accept `role: "system"` entries inside `messages` on supported models. On Bedrock's `bedrock-runtime`, this works through InvokeModel only, not Converse. Those platforms, and the models that support such mid-conversation system messages, also offer the one-turn variant, set with `clear_at: "next_user_message"` and known as a turn-scoped system message. The variant is in beta and requires the `mid-conversation-system-clear-at-2026-08-21` header.